February 22, 2027 appears only once in the schedule that Anthropic announced on November 23, 2026 for retiring Claude Opus 4.5, and it comes with a condition. To qualify, an Azure subscription had to send the model requests before January 22, 2027. Subscriptions without such requests kept the earlier date, as did customers of the Claude API, Claude Models on Google Cloud (Anthropic managed) and Claude Platform on AWS. Of the platforms Anthropic operates, the sole one offering this extension was Microsoft Foundry.